**Does Anthropic's knowledge-work-plugins repo have anything for putting Zoom meetings inside an iPhone app?**

Yes. The anthropics/knowledge-work-plugins GitHub repository includes a partner-built Zoom plugin, a Claude plugin for planning, building and debugging Zoom integrations. One of its skills is `zoom-meeting-sdk-ios`, defined in this file:

```
partner-built/zoom-plugin/skills/meeting-sdk/ios/SKILL.md
```

The skill is about the Zoom Meeting SDK for native iOS apps. Its own instruction on when to apply it reads: "Use this skill when building iOS apps with embedded Zoom meeting capabilities." For Zoom's documentation on the iOS Meeting SDK, it points to https://developers.zoom.us/docs/meeting-sdk/ios/, and for the API reference it points to https://marketplacefront.zoom.us/sdk/meeting/ios/annotated.html.